**We pipe everything into a SIEM. Can Cowork feed it, and would that count as our audit log?**

Cowork can feed it, but the stream isn't a substitute for an audit log. On Claude Team and Enterprise plans where Chat and Cowork are separate options, owners can stream Cowork events through OpenTelemetry to SIEM (security information and event management) and observability tools. Your security team then gains visibility into tool calls, file access, human approval decisions, and more. For compliance purposes, though, OpenTelemetry streaming doesn't replace audit logging, so treat it as a monitoring feed. The "Monitoring" guide lists the setup steps and supported events.